**Choosing a handler for session startup in Claude Code**

An HTTP endpoint, an LLM prompt, or a subagent can serve as a Claude Code hook, yet none of them is supported at the moment a session begins or resumes. Work at that point has to be done by a shell command or by a call to an MCP tool. In configuration terms, the `SessionStart` event supports `type: "command"` and `type: "mcp_tool"` hooks and no other type.